A technical director already has a simple loop that prompts a model until a formatted file comes out. Before moving it to a hosted service, she asks whether there is any measured gain in results, or only less infrastructure to maintain.

Anthropic reported one such measurement when it announced Claude Managed Agents on April 8, 2026. In its internal testing around structured file generation, Managed Agents improved outcome task success by up to 10 points over a standard prompting loop, and the largest gains came on the hardest problems. She should read the number with its conditions. It is Anthropic's own internal result, it concerns structured file generation, the comparison is a standard prompting loop, and "up to 10 points" is an upper figure.